**Q: So I added Zoom's Campaign SDK, and whenever I call one of its methods I get an error thrown at me. What usually goes wrong here?**

Three likely causes appear in "Common Drift and Breaks", the Contact Center troubleshooting guide in the partner-built Zoom plugin for Claude. The first is timing: the methods are being called before the `zoomCampaignSdk:ready` event. The second is setup, meaning an invalid API key or a missing campaign configuration. The third is that the script is being blocked, whether by CSP (Content Security Policy), by ad-blockers, or somewhere along the tag-manager path. The plugin and its guide live in the GitHub repository anthropics/knowledge-work-plugins.